A podcast producer, Samira, records interviews over video calls. One session contains a failed take she wants gone, but the rest must stay, and her developer needs to know which call removes only that file.

The Cloud Recording table in the partner-built Zoom plugin's Meetings reference (Anthropic's anthropics/knowledge-work-plugins repository) lists four relevant Zoom Meetings API endpoints:

```
GET    /users/{userId}/recordings
GET    /meetings/{meetingId}/recordings
DELETE /meetings/{meetingId}/recordings
DELETE /meetings/{meetingId}/recordings/{recordingId}
```

The first lists all recordings (`recordingsList`), and the second gets a meeting's recordings (`recordingGet`). The two DELETE calls differ in reach. Without a recording ID, the call deletes meeting or webinar recordings (`recordingDelete`). With `{recordingId}` on the end, it deletes a single recording file for a meeting or webinar (`recordingDeleteOne`). Samira's developer uses `recordingDeleteOne`, since only the failed take should go.